**Tokens, calls or seconds: which one should I limit on my Claude agent?**

Match the limit to the problem you're trying to contain. Limit seconds when a user is waiting, with a timeout in your code and a clock shown to the model. Limit calls when loops are the risk, with a turn cap in your code and a message telling the model its next call is its last. Limit tokens when replies run long, with the Claude API's `max_tokens` and a task budget. In each pair, the first is a stop enforced from outside the model and the second is a signal the model can see, and they work best together.